**Stopping a repeated correction in Claude Code**

A developer keeps reminding Claude Code to use server actions rather than API routes, and the reminder is needed over and over. The fix is an explicit request: ask Claude to save the rule to memory. When the project is opened again later, Claude already knows it. The memory in question is the CLAUDE.md file, which Claude Code reads automatically at the start of every session.